To tell a waiting user what a Claude-based agent is doing at the earliest moment, an app that streams from the Messages API doesn't have to wait for the tool's input or for the finished response. The tool's name is available when the tool call's `tool_use` block opens, and the app can turn that name into plain words for its status line, the single line of text displayed during the wait. The event to act on is `content_block_start`:

```json
{"type": "content_block_start", "index": 0,
 "content_block": {"type": "tool_use", "id": "toolu_01",
                   "name": "lookup_project_status", "input": {}}}
```